**The "create a Skill" request to Claude A**

The request that turns finished work into an Agent Skill goes to Claude A, the Claude instance the developer just solved the task with. It can spell out what belongs in the Skill. After a BigQuery analysis, it could read:

```text
Create a Skill that captures this BigQuery analysis pattern we just used. Include the table schemas, naming conventions, and the rule about filtering test accounts.
```

Three items are named for inclusion: schemas, naming conventions and the test-account rule.